**Q: Quick Python snippet to print every thread in a Claude Managed Agents session with its state?**

Iterate over `client.beta.sessions.threads.list`, passing the session's ID, and read `agent` and `status` from each thread. With the Python SDK and Claude Managed Agents (beta):

```python
for thread in client.beta.sessions.threads.list(session.id):
    agent = thread.agent
    label = agent.type if agent.type == "advisor" else agent.name
    print(f"[{label}] {thread.status}")
```

Here `session` is your existing session. The label line treats advisors separately: when `agent.type` is `"advisor"`, the type serves as the label, and for any other agent the label is `agent.name`. The full list includes the primary thread along with the child threads.